The head of a workers' association in another trade wonders whether anyone has built an AI tool for working people that her group could learn from, and whether its makers are hearing from groups like hers. Ask Aya, the worker-governed AI support tool that the National Domestic Workers Alliance (NDWA) built on Claude, is one such case. According to Alistair Stephenson, NDWA's Chief Strategy and Impact Officer, Ask Aya was increasingly being recognized as a pilot for what is possible when AI is built to serve working people. He told Anthropic that other industries and workforce communities were already approaching NDWA, asking for help to replicate the model for their own workers. By Stephenson's account, her association would not be the first from outside domestic work to make that request.